**Optional sample size parameters in the clinical-trial-protocol skill**

The clinical-trial-protocol skill in Anthropic's life-sciences repository has three optional sample size parameters, with the same defaults for continuous and binary endpoints. Its prompt presents them this way:

```
Optional parameters (press Enter to use defaults):
- Alpha (Type I error rate): 0.05 (5%)
- Power: 0.80 (80%)
- Expected dropout rate: 0.15 (15%)

Would you like to customize these optional parameters? (Yes/No, default: No)
```

Because the default answer is No, the three values stand unless the user asks to change them.